The organiser of a neighbourhood running club wants a little app on Val Town: a page where members sign in, a database of upcoming runs, and a weekly reminder sent by email. Before starting, he wants to know whether the Val Town plugin in the Claude marketplace has skills for each of those parts.

The plugin's platform skills span eight areas: HTTP vals, cron/intervals, SQLite, email, OAuth, React UI, third-party integrations and templates. His plan maps onto several of them. The sign-in falls under OAuth, the list of runs under SQLite, the weekly schedule under cron/intervals, the reminder under email, and the page itself under React UI and HTTP vals. These skills come bundled in the Val Town plugin alongside the Val Town MCP server, so he gets them by installing that one plugin.